**Migration memo: taking a Claude refusal retry to another platform or API**

A service currently redeems fallback credit on the Claude API. This beta feature returns a token with a refusal, and the token makes a retry on another model cheaper. The team wants to know what survives each planned move.

**Moving clouds.** The feature is in beta on Claude Platform on AWS, Amazon Bedrock, Amazon Bedrock (bedrock-runtime), Microsoft Foundry, and Claude Models on Google Cloud in both the Anthropic managed and Google managed forms, as well as on the Claude API. One difference matters. Amazon Bedrock and the Google managed offering have no workspaces, so the token there is bound to your caller identity.

**Changing models.** Check the new model against the supported list:

| Family | Model IDs |
|---|---|
| Fable | `claude-fable-5-2`, `claude-fable-5-1`, `claude-fable-5` |
| Mythos | `claude-mythos-5-2`, `claude-mythos-5-1` |
| Opus | `claude-opus-5-6`, `claude-opus-5-5`, `claude-opus-5` |
| Sonnet | `claude-sonnet-5-6`, `claude-sonnet-5-5` |

**Adopting Resumable Messages.** For those requests, retry on the other model with the resumption token. It delivers the same credit, so the saving is kept through a different mechanism.

**Rebuilding on Managed Agents.** Fallback credit does not come along, since only the Messages API offers it. Plan separate handling for refused turns.

**Rules to carry over.** Wherever the token is still redeemed, three conditions apply. The retry repeats the same request. It reaches a permitted fallback model within 5 minutes of the refusal. The first request and the retry each send the `fallback-credit-2026-07-01` beta. A migration that adds a slow queue between refusal and retry can break the second condition, and one that sets betas in only one code path can break the third.